A theatre's publicity officer has written a paragraph describing the Spotify advertising for a new season. Turning it into a campaign with its groups of ads, one piece at a time, looks slow, and he fears mistakes along the way.

The build-campaign component of the Spotify Ads API plugin, listed in the Claude marketplace, is designed to start from such a paragraph. It creates a full campaign from a plain-text description, meaning the campaign, its ad sets and its ads. It does so by parsing natural language into structured API calls.

On the question of mistakes, build-campaign prefers the draft workflow, and the stated reason is "safer creation with batch validation". The officer supplies his description in plain text, and the preferred route is to create the pieces as drafts.